Two gaps can appear in the full viewer's report on a Claude app eval: performance columns full of zeros because the runner tracked different fields than the defaults, and a model that the built-in price table does not list. The `/claude-api build-eval` workflow closes both in `.claude/hillclimb/<flow>/_state.json`, the file that also declares `metrics`. The measured fields are listed in `perf_fields`, and the missing rates are supplied as `prices: {model_id: {in, out}}`.